Fast drafting alone does not mean a prospect has heard back, since drafted replies wait for the owner's approval. That is why a report on inbound leads shows how long the oldest draft has been waiting, a figure that prompts approval of the batch and keeps response time honest. Beside it sits the median time to draft, treated as proof that the work gets done overnight. "Lead with the two times" is the instruction for the scheduled-run digest in the speed-to-lead skill of Anthropic's Small Business plugin.